**Filtering user profiles by enforcement status and working with eligibility lists (Go)**

Listing user profiles by enforcement status, and listing, retrieving or downloading eligibility lists, became possible on the beta user profiles resource on 2026-12-07. That update also brought `enforcement_status`, `enforcement_actions` and `programs`. It aligned the beta fields with the generally available resource while adding `policy_attestations`, kept the enrollment URL method, and ended the default sending of a beta value. The release responsible was anthropic-sdk-go 2.19.0, the Anthropic Go SDK.